An unexpectedly large API bill and output that falls short of the task can both come from the same decision when shipping an app with Claude. The first happens when a developer defaults to the smartest model for everything. The second is a risk when the developer simply takes the cheapest one. Both trace back to which Claude model was selected, since Anthropic's tiers (Haiku, Sonnet, Opus and Fable) each trade quality against cost differently.